Shortly before a client demo, a QA tester finds that something is wrong with the video session in her team's iPhone app, which is built on the Zoom Video SDK. She has little time and wants a quick list of things to check, not a long guide.

The file for this is `RUNBOOK.md`, part of the `zoom-video-sdk-ios` skill. That skill covers custom video sessions in native iOS apps and ships in the partner-built Zoom plugin in Anthropic's knowledge-work-plugins GitHub repository. Under its "Operations" heading, the skill links the runbook with this description: "5-minute preflight and debugging checklist."

The description names two uses: preflight, meaning checks made before starting, and debugging, which is her case. She can open `RUNBOOK.md` beside the skill's `SKILL.md`. It is separate from `troubleshooting/common-issues.md`, the last item in the skill's numbered "Start Here" reading list.